Lena is building an admin dashboard for a Claude Enterprise customer, with one card per team showing its Claude Code configuration. She needs the response shape before she writes her parser.

Each card can be filled from Get RBAC Group Claude Code Managed Settings (`GET /v1/organizations/claude_code/managed_settings/rbac_groups/{rbac_group_id}`), part of the beta Claude Code Managed Settings API for Claude Enterprise organizations only. It returns a `BetaClaudeCodeRBACGroupManagedSettings` object with six fields: `type`, `created_at`, `rbac_group_id`, `rbac_group_status`, `settings` and `updated_at`. The `type` is always `claude_code_rbac_group_managed_settings`.

```json
{
  "created_at": "2019-12-27T18:11:19.117Z",
  "rbac_group_id": "rbac_group_012rppKaSVsmTo6NqRDXQXNF",
  "rbac_group_status": {
    "type": "active"
  },
  "settings": {
    "foo": "bar"
  },
  "type": "claude_code_rbac_group_managed_settings",
  "updated_at": "2019-12-27T18:11:19.117Z"
}
```

Her parser should allow `settings` to be `null`, which happens when the document can no longer be read. Requests need the header `anthropic-beta: ce-claude-code-managed-settings-2026-10-06` and an organization-level Admin API key with the `read:claude_code_managed_settings` scope.